**"Only our stage crew will ever open it"**

A theater's technical director wants a single web page that turns rehearsal notes into cue lists. Skipping a server would save a weekend, so he plans to paste the Claude API key into the page's JavaScript and share the link with twelve crew members.

The call to the Claude API belongs on his own back end, and the tool being internal does not change that. Anyone who can open the webpage can copy a credential out of its code and then use it for anything that credential allows, well beyond cue lists.

The page should send the notes to a server he runs, where the Anthropic TypeScript SDK makes the request. Supported runtimes include Node.js 20 LTS or later (non-EOL versions), Cloudflare Workers and Vercel Edge Runtime. By default the client reads the key from the `ANTHROPIC_API_KEY` environment variable.